**Five JSON fields to exchange a customer's refresh token**

Exchanging a stored refresh token for a new pair under Linked billing, part of the Claude Platform OAuth beta, takes a JSON body that names the grant type, carries the token, and identifies and authenticates your app. The JWT in the last field comes from your identity provider. Anthropic's Python sample rereads it from disk for every refresh request it assembles, with `Path(os.environ["CLIENT_ASSERTION_FILE"]).read_text().strip()`, and does so ahead of marking the tokens on hold. That read lives in the `client_assertion()` helper.

```json
{
  "grant_type": "refresh_token",
  "refresh_token": "<stored refresh token>",
  "client_id": "clid_01ABcDeFgHiJkLmNoPqRsTuV",
  "client_assertion_type": "urn:ietf:params:oauth:client-assertion-type:jwt-bearer",
  "client_assertion": "<JWT>"
}
```